Priyanka is building a meal planner for athletes with Claude and wants a model answer in her prompt. Writing a flawless plan by hand would take her an afternoon. She has already run a prompt evaluation, which scores Claude's output on a set of test cases, and its HTML report lists each case, its criteria, the output and a score.

That report is a good place to find examples. She looks for the rows that scored 10, or the highest score available if none reached 10, and copies those input/output pairs into her prompt, the input inside `<sample_input>` tags and the output inside `<ideal_output>` tags. Using top-scoring pairs helps Claude understand what "perfect" looks like for her specific task.